A developer who runs Claude in bypass permissions mode is surprised when it stops to ask before sending a log file to the company's ticketing connector. In Claude Desktop on 3P 19.56994.0 or later, this prompt is part of exchanging files with a managed MCP server, a connector that an administrator deploys to users' devices.

Claude asks the user once before it sends the first file to a server. It also asks once before it saves the first file that the server offers for download. Both questions appear even in **Auto mode** and bypass permissions mode.

Once the developer approves, the tool's policy (`allow`, `ask`, or `blocked` in the server's `toolPolicy`) and the permission mode decide whether Claude asks before a call.